A stalled parcel can be retracked, a shipment record corrected, a final delivery status marked, and a return taken through approval, receiving, and resolution, all from a conversation with Claude. Two conditions apply: the user confirms the action, and, according to the marketplace listing, the action stays within the user's organization and the user's own AfterShip role. The plugin that provides these actions is AfterShip Post-Purchase.